# Design note: one Slack thread, one Claude Managed Agents session

**Context.** The Claude Cookbook's Slack data analyst bot (April 8, 2026) is written with Bolt for Python and the beta session methods of the Anthropic Python SDK. Users ask about a CSV and then reply in the thread to dig further into the same data.

**Decision.** The thread is the unit of conversation, and each one gets its own session. The link is recorded in both directions. `client.beta.sessions.create` receives `environment_id`, `agent` (`{"type": "agent", "id": ..., "version": ...}`), `resources`, `title` and `metadata={"slack_channel": channel, "slack_thread_ts": thread_ts}`, which tells any reader of the event stream where to reply. The bot's `thread_sessions` dictionary maps each `thread_ts` to its session ID.

**Why it works.** A session keeps its container filesystem and conversation history across turns. A follow-up is therefore just another `user.message` event sent to the same session ID with `client.beta.sessions.events.send`, followed by streaming events again. The bot's `continue_session` function performs those two steps.

**Routing replies.** No second @mention is needed, because this handler watches ordinary messages:

```python
@app.event("message")
def on_thread_reply(event, ack):
    ack()
    thread_ts = event.get("thread_ts")
    if event.get("subtype"):
        return
    if not thread_ts or event.get("bot_id") or thread_ts not in thread_sessions:
        return
    threading.Thread(
        target=continue_session,
        args=(thread_sessions[thread_ts], event["channel"], thread_ts, event["text"]),
    ).start()
```

It acknowledges the event, discards edits, deletes and other subtypes, bot messages, messages outside a thread and threads with no session, and moves the remaining work to a background thread.

**Known limitation.** `thread_sessions` is a plain Python dictionary. Conversations survive a bot restart only if it is persisted to a database. Sessions stay open for replies, so a production bot should also archive them when threads go stale.